**Trying an experimental capability without duplicating the agent**

Mei maintains a scheduling agent for a chain of dental offices, written with the Anthropic Python SDK. She wants to test a beta feature in some runs and was about to copy her whole request function into a second version.

One function can handle both. A request that uses beta features goes through `client.beta.messages.create` with a `betas` argument, while a request without betas uses `client.messages.create`. The Claude Cookbook guide "Cost Optimization on the Claude API" (August 9, 2026) picks the method at runtime:

```python
create = client.beta.messages.create if betas else client.messages.create
extra = {}
if betas:
    extra["betas"] = betas

r = create(model=model, max_tokens=4096, messages=messages, **extra)
```

When Mei passes `betas=None`, the standard method runs and no `betas` argument is sent. When she supplies betas, the call goes through the beta method.